Most of Owen's engineering department works on Macs and Linux, but the firmware group uses Windows. He is about to require restrictions on Claude Code's shell commands and doesn't want to lock the firmware group out.

The restriction is Bash sandboxing, and on Windows it runs only in WSL2. A policy with `sandbox.enabled` and `sandbox.failIfUnavailable` set to `true` makes Claude Code exit at startup on native Windows. Owen has two ways to handle this before he deploys:

- **Move developers to WSL2**: they install Claude Code in WSL2 and prepare that setup with `bubblewrap` and `socat`.
- **Skip Windows computers**: he delivers the policy through MDM or a `managed-settings.json` file to macOS and Linux computers only.

His delivery method affects the choice. If the organization uses server-managed settings, moving developers to WSL2 is the option to pick, because those settings reach native Windows computers too.